**Why repeated edits to a big skill use so many tokens (Claude Desktop on 3P)**

Several hundred thousand input tokens can go to checking a single 1 MB skill or plugin in Claude Desktop on third-party (3P), and the check runs again every time the skill or plugin is saved. Plugins longer than that are split up from version 20.12914.0 onward, with one request or more per part. The feature behind this usage is skill scanning, which has a Claude model on the organization's inference provider look for signs of malicious content once an administrator turns it on.